"Wrong domain or ID" names the repair for a Claude Enterprise MCP tunnel whose setup stored an incorrect value. The fix is to correct the value that setup stored, whether the mistake is in the domain or in the ID. This procedure has its own reference topic, apart from Setup repairs, which deals with running setup again or revoking an unused certificate authority.